Ferry departures change through the day, so a harbour information kiosk built in Go needs Claude to read the operator's notice page as it stands now. The developer has been appending random characters to the page address in the hope of avoiding a stored copy.

The web fetch tool, one of the Anthropic-defined tools, has a setting for this. The Anthropic Go SDK provides the tool as `WebFetchTool20260318Param`, and setting `UseCache: anthropic.Bool(false)` on it bypasses the cache:

```go
fetch := anthropic.WebFetchTool20260318Param{
    UseCache: anthropic.Bool(false),
}
```

The value is passed through the `anthropic.Bool` helper. `Name` and `Type` stay unset, because they are `constant.*` types whose zero value marshals correctly. To use the tool, the kiosk wraps the struct in `ToolUnionParam` with the matching `Of*` field and adds it to the request's `Tools:` slice.